The change checklist at a semiconductor test lab has a blank line: "Confirm the downloads came from Anthropic." The engineer is linking a yield-data MCP server to claude.ai.

For a Claude Enterprise MCP tunnel, cosign 3 or later checks the signatures and provenance of the Helm chart and both images. She replaces the placeholders with digests from the MCP tunnel releases page and runs this in bash or zsh:

```bash
(
  set -- \
    --certificate-identity-regexp '^https://github\.com/anthropics/(mcp-gateway|tunnel)/\.github/workflows/publish\.yml@refs/heads/main$' \
    --certificate-oidc-issuer https://token.actions.githubusercontent.com
  for REF in \
    us-docker.pkg.dev/anthropic-public-registry/charts/tunnel@<chart-digest> \
    us-docker.pkg.dev/anthropic-public-registry/images/tunnel-gateway@<gateway-digest> \
    us-docker.pkg.dev/anthropic-public-registry/images/tunnel-client@<client-digest>
  do
    cosign verify "$@" "$REF" > /dev/null &&
      cosign verify-attestation --type slsaprovenance1 "$@" "$REF" > /dev/null &&
      echo "Verified $REF" || exit 1
  done
)
```

She then counts the `Verified` lines. Three means she deploys by these digests, copying the release to a private registry if the lab uses one. Fewer than three means she doesn't deploy the release and looks up the fix under "Verification fails." The check is repeated before each install or upgrade.